A hook in Claude Code is a shell command that runs automatically at a defined point in Claude's lifecycle. Such points include before a tool runs (a tool being a capability like editing or running bash), after an edit, and on session start. Hooks are commonly used for auto-formatting, for linting and for blocking unsafe commands. The `/hooks` command shows the hook configuration for tool events.